**Q: Does Anthropic's brand review skill look at what the copy is saying, or only at how it's worded?**

It examines the message as well, through the Messaging Pillars check. Messaging pillars are the key themes a brand consistently communicates. When brand guidelines are configured, the `brand-review` skill in Anthropic's Marketing plugin asks whether the content aligns with the defined messaging pillars or value propositions. It also asks whether the claims in the piece are consistent with approved messaging. Finally, it considers whether the content reinforces or contradicts the brand's positioning. A draft with clean grammar could still be flagged here if its claims depart from approved messaging.